Marta, a data engineer, set up a bar at the bottom of Claude Code that shows her git branch and context percentage. Twice in one morning it vanished: once when she opened the help menu, and again when Claude Code asked her permission before taking an action. She began checking her script for a crash.

Nothing in the script is broken. That bar is the Claude Code status line, which displays the output of a shell command set in the `statusLine` setting, and Claude Code hides it temporarily during certain UI interactions. The help menu and permission prompts are among them. A disappearance at those moments is the intended behavior and calls for no change to the script or to `~/.claude/settings.json`. When she debugs her script, she should judge it by what appears during normal use, outside the help menu and permission prompts.